# Session identity in Claude Code self-hosted environments

A self-hosted environment runs Claude Code cloud sessions on infrastructure that your organization operates rather than on Anthropic's. The feature is in public beta on Team and Enterprise plans, and it stays off until an Owner turns on **Allow self-hosted environments** on the **Cloud environments** admin page (claude.ai/admin-settings/cloud-environments).

Since the session lives inside your network, Claude can reach internal services directly. Those services then face two questions: did this request come from a session in our environment, and which user or service identity created that session? The answer is a JSON Web Token (JWT), signed by Anthropic, that each session finds in the `CLAUDE_CODE_SESSION_ACCESS_TOKEN` environment variable. The session sends it as an ordinary bearer credential, as in a script that calls `curl -H "Authorization: Bearer $CLAUDE_CODE_SESSION_ACCESS_TOKEN"`. The receiving service fetches the keys Anthropic publishes, checks the signature, and grants access according to the claims. Wrapper scripts inside the session have a second route and can use the decoder built into the runner binary.

One setup is an exception. A session behind a self-hosted Agent Proxy is by default given a token that functions only through the proxy, and your services cannot verify it. Registering the runner directly is what makes session tokens verifiable.

A valid token establishes that Anthropic issued it for one session in one environment. It also establishes how the session began: through a user in your organization, or through the organization's service identity, which is how Claude Tag channel sessions start. It says nothing about which process on the runner host is presenting it, because any code Claude runs, and any tool or MCP server the session launches, can read the variable and send its value.